On Claude Models on Google Cloud (Anthropic managed), workspace geo is preset and not configurable. Every workspace uses `"us"` for this setting, which covers where data is stored at rest and where endpoint processing such as code execution takes place. The Claude Console leaves out the **Workspace geo** field on this platform. Where model inference runs is a separate matter: those workspaces default to `"global"`, and US-only inference requires `inference_geo: "us"` on each request.